**Finding out which credential was deleted**

*We clean up several vault credentials one after another through the Claude API, and I'd like to log each one as it goes. Does the delete response say which credential it refers to, and what does the value look like?*

It does. The beta Delete a Credential endpoint returns a confirmation object called `BetaManagedAgentsDeletedCredential`, and its `vault_credential_id` field is a string holding the unique ID of the credential that was deleted. These IDs have the form `vcrd_...`, for example:

```json
"vault_credential_id": "vcrd_011CZkZEMt8gZan2iYPQfSkw"
```

Log that field. The object also has an `id` field with the same value, but `id` is deprecated in favor of `vault_credential_id`.